**How do I see what changed between Claude Code versions?**

*Is there an in-session way to look up release notes? Ideally searchable.*

Run `/changelog`. It lets you browse the release notes for each version of Claude Code and search through them, so you can look for a feature by name without leaving your session. `/release-notes` is an alias for the same command, so either name works:

```
/changelog
```

One condition applies: `/changelog` requires Claude Code v2.1.345 or later. If you're on an earlier version, update before relying on it.